A developer who works in Cursor, VS Code or another stdio-based MCP client, and who wants to reach BlueConic tenant data through MCP tools, can use the codebase that Claude users rely on. One codebase serves Claude and those other clients. It is BlueConic MCP, the locally running software listed as the BlueConic plugin in the Claude marketplace, which exposes BlueConic's read-only GET endpoints as MCP tools.